**How do I see which servers the MCP Inspector has saved logins for, without actually hitting any of them?**

Run the MCP Inspector CLI with `--list-stored-auth`. It prints an object of the form `{ oauthStatePath, storedServerUrls }` and exits without connecting to a server.

The `oauthStatePath` value is the location of the OAuth state file, and `storedServerUrls` holds the server URLs with stored auth. Because the web client, CLI and TUI all resolve the state file path the same way, the output is a useful check before you run a script with `--use-stored-auth`: you can confirm that the URL you plan to pass as `--server-url` is among the stored ones.